Sleep, re-fetch, check again: that cycle fills the time between creating a Claude message batch and reading its results in Anthropic's C# example. The sleep lasts one minute, written as `await Task.Delay(TimeSpan.FromSeconds(60))`. The re-fetch assigns the return value of `client.Messages.Batches.Retrieve(batch.ID)` back to the `batch` variable. With the Anthropic C# SDK, the check compares `ProcessingStatus` to the string `"ended"`, and only when they match does the code leave the loop.

```csharp
while (batch.ProcessingStatus != "ended")
{
    await Task.Delay(TimeSpan.FromSeconds(60));                // sleep
    batch = await client.Messages.Batches.Retrieve(batch.ID);  // re-fetch
}
```